**I'm brand new to this and trying to picture it: someone types a command to my bot in Zoom Team Chat, and then what happens, step by step?**

The Team Chat samples reference in the partner-built Zoom plugin for Claude describes a seven-step lifecycle common to all the Zoom sample chatbots it analyzes:

1. The user takes an action: a slash command, a button click or a message.
2. Zoom sends a webhook to the Bot Endpoint URL.
3. The server verifies the signature.
4. The server responds 200 immediately.
5. The server processes the request asynchronously.
6. The server calls external APIs if needed.
7. The server sends a chatbot message back to Zoom.

The 200 response in step 4 and the chatbot message in step 7 are separate: the acknowledgment comes before processing, and the message comes after it.